**Team Chat Subscription settings in Zoom Marketplace**

Team Chat Subscription is the Zoom Marketplace page where a Zoom Team Chat bot is connected to its server, as described in the chatbot setup example of the team-chat skill in the partner-built Zoom plugin (Anthropic's knowledge-work-plugins repository). A developer opens the app in Zoom Marketplace, navigates to Features → Team Chat Subscription, fills in two fields and clicks Save. The Bot Endpoint URL is the server's public HTTPS address followed by `/webhook`, which during local testing is the ngrok URL. The Slash Command is what users type in chat to address the bot.

```
Bot Endpoint URL: https://abc123.ngrok.io/webhook
Slash Command:    /mybot
```